**Welcome note for a new teammate: our first Claude Managed Agents environment**

Before you start any agent session, you need an environment. In Claude Managed Agents that is a reusable configuration template for the containers where tools run, and every session references one through `environment_id`. This TypeScript call creates the kind we use most:

```ts
const env = await client.beta.environments.create({
  name: "my_env",
  config: {
    type: "cloud",
    networking: { type: "limited", allow_package_managers: true, allow_mcp_servers: true },
  },
});
```

You won't find `managed-agents-2026-04-01` in the call, because the SDK supplies it for you.

Read the two `type` keys separately. The outer one, `config.type`, picks the place where tools execute: `"cloud"` means Anthropic's infrastructure and `"self_hosted"` means your own. The inner one, `config.networking.type`, picks the network policy. Here `"limited"` blocks traffic by default, and the two flags open it to package managers and to the agent's MCP servers. That inner policy does not apply to a `self_hosted` environment.

Creation is one of six things you can do with environments. At the HTTP level they are:

- create with `POST /v1/environments`
- list with `GET /v1/environments`
- fetch one with `GET /v1/environments/{id}`
- update with `POST /v1/environments/{id}`
- remove with `DELETE /v1/environments/{id}`
- archive with `POST /v1/environments/{id}/archive`

Update shares its path with get and delete, and its method is `POST`.

Please check what already exists before adding another environment. The list endpoint is paginated through `limit` and `page`, so one response may not show everything, and an environment missing from the first page can still be on a later one.